**Making a Claude agent act without being told each time**

Some applications want Claude to make edits by default, without users having to phrase each request as a command. For Claude 4.6 and later models and Claude Haiku 4.5, the system prompt can set that default. Tell Claude to implement changes and not stop at suggestions. When intent is unclear, it should pick the most useful likely action and look up missing details with tools instead of guessing. It should also judge whether a tool call, such as reading or editing a file, is wanted. Anthropic's sample prompt wraps these instructions in `<default_to_action>` tags.